`cert_file`, `key_file`, `token_file`, and `secret_file` are path settings that point a self-hosted Claude Managed Agents server at the secrets it uses to obtain short-lived model gateway tokens (supplier `oauth_exchange`). Each is required with its auth type:

| Setting | Required with |
| --- | --- |
| `inference.credentials.assertion.auth.cert_file` | `mtls` |
| `inference.credentials.assertion.auth.key_file` | `mtls` |
| `inference.credentials.assertion.auth.token_file` | `bearer_file` |
| `inference.credentials.exchange.auth.secret_file` | `client_secret_basic` or `client_secret_post` |